HTTP 421, when an MCP server returns it through an MCP tunnel in Claude Enterprise, is the server refusing the `Host` header of the request. That header holds the host and port of the route's internal URL, the address that the tunnel's proxy uses for the server. If that address is `docs-mcp.example.corp` on port 8080, add `docs-mcp.example.corp:8080` to the server's allowed hosts. Include both parts, the host and the port.